Now and then a bedtime-story app's Claude test run stops mid-sentence. The developer has been typing in zeros for those stories, which drags the average down and hides the cause. Claude Platform's hillclimb eval report has a dedicated marker. In the v2 state schema, a `RepResult` (one repeated run of a test case) carries `status` only when the rep is not `'ok'`, for example `'truncated'`. Its `scores` is then the empty object `{}`.

```json
[
  { "scores": { "charm": 8 } },
  { "status": "truncated", "scores": {} }
]
```

The finished story has no `status` field at all. The cut-off story has the status and no scores. Truncated rows are counted in the variant's `errors`, along with failed attempts, and appear as a "WARNING N not scored" badge. They never enter the means.